A backend developer who is an Admin of his company's Claude Console organization asked Anthropic for help with an API problem two days ago. He has heard nothing yet, and his habit with other vendors is to file the same ticket again each morning until someone responds.

With Anthropic support, that habit works against him. A Claude or Console user still waiting on an answer should not open another request about the same issue. A second request becomes a duplicate that has to be re-triaged, and this usually slows the answer down. Support is asynchronous, and response times vary by plan and by how severe the issue is.

The right step is to reply in the conversation he already started. He can reach the support messenger by clicking his initials or name in the lower left corner of the Console and selecting "Get help."